Someone looking for educational help with OpenAI ChatGPT Ads inside Claude can find an independent plugin for it in the marketplace on claude.com. Its maker is Automations.app, and its listing states plainly: "Not affiliated with or endorsed by OpenAI." That plugin of educational skills goes by the name OpenAI Ads Optimizer by Automations.app.